Reporting current security control results for all organizations beneath a parent organization means making one request per organization, because a single call covers only one. Each answer is a snapshot as of request time, with nothing about earlier states. Questions about what changed, when, and by whom belong to the Activity Feed instead. The snapshot tool is the Compliance API's results endpoint for Security posture, the claude.ai page that compares Claude settings with Anthropic's recommended controls.